Someone weighing a job in customer service has heard that the work means flipping between several chats at once until exhaustion sets in. She asks how the role changes when an AI assistant takes part of the load.

Lyft's support team is one example. After Lyft adopted Claude to power its AI assistant, agents began handling one customer at a time instead of juggling multiple chats. In 2023, some had been dealing with three or four customers simultaneously. With a single customer, agents have room to understand the full context of an issue, think critically about solutions and anticipate what else the person might need. According to Anthropic's Lyft case study, agents now say they can see a real career path at Lyft, which the study reads as a shift away from the burnout common in support teams.